Lost runners, waiting sessions, and a down orchestrator are handled by extra Prometheus rules that go alongside the sample alerts for a Claude Code self-hosted environment (public beta, Team and Enterprise plans). Which ones to add depends on how you run the fleet. With on-demand runners, which the orchestrator starts as sessions queue, add `ClaudeOrchestratorSessionsWaiting`, `ClaudeOrchestratorQueueWaitHigh`, and `ClaudeOrchestratorAbsent`. With a fixed fleet of runners executing your cloud sessions, the rule to add is `ClaudeRunnersBelowFloor`.